Every time a school hires a teacher, the office administrator starts the same onboarding work in Wrike from a saved pattern and files a request for a laptop through a form. He would like to handle both from Claude.

The Wrike plugin for Claude lists tools for Wrike blueprints and for request forms. The two blueprint tools are `search_blueprints`, which searches blueprints, and `create_item_from_blueprint`, which creates an item from one. The four request form tools are `search_requestforms` to find forms, `get_requestform` to get one, `prefill_requestform` to prefill it and `submit_requestform` to submit it. Prefilling and submitting are separate tools. The search tool uses the plural `requestforms`, while the other three use the singular `requestform`. All six are named in the plugin's listing at claude.com/marketplace/plugins/wrike.